Search, recommendations, and anomaly detection are all tasks where an application benefits from knowing how alike two texts are in meaning. That measure is known as semantic similarity, and it becomes measurable once text is represented numerically. The numerical representations that make this possible are called text embeddings, and an embedding model is what produces them.